Reading through her bakery's cake-order bot, a developer spots leftovers: an outdated workaround, the pickup hours written out three times, and one line asking for brief replies while another demands full detail. She plans to delete them and announce a faster bot.

These are the problems that the `/claude-api prompt-audit` subcommand catches in a Claude API prompt: instructions that are dated, repeated or in conflict with each other. `/claude-api latency-optimize` draws on it when the prompt text is the thing to change. The announcement has to wait, though. In latency work, every edit that the audit suggests is a proposal until two things are shown on this workload: the project's eval confirms quality held, and a measurement confirms the wait fell. Without an eval, any timing is labeled "quality not checked", and a difference inside the noise is reported as "can't tell".